**Leaving a margin before Claude Code ends a call**

A tool that backs up three databases at 10 minutes each, on an MCP server that Claude Code reaches at a URL, times out if it reports only after each backup. The default limit over HTTP is five minutes of silence. Reporting during each backup, such as every 30 seconds, keeps the timer far from that point. The aim when choosing an interval is to send progress updates frequently enough that the timer stays well short of Claude Code's idle timeout.